**Five wrong assumptions about Enterprise Frontier Safeguards**

Enterprise Frontier Safeguards (EFS) is Anthropic's beta form of Zero Data Retention for eligible organizations that use Claude's most capable models. Each assumption below is followed by how EFS actually behaves.

**"The customer-owned bucket is an optional extra."** EFS depends on it. A workspace that gives up customer-owned storage is no longer on EFS.

**"Owning the storage means we choose the detection logic."** Customers can't add classifiers. Traffic is checked by Anthropic's automated safety monitoring, the systems that look for misuse patterns across many requests.

**"Our organizations share an AWS account, so they can share a bucket."** Sharing the account is allowed. Sharing the bucket isn't: use of a bucket binds it to a single Anthropic organization, and every organization needs its own bucket with its own KMS key.

**"The save went through, so Transcripts will arrive in our separate bucket."** A Transcript is a readable copy of a prompt and response. When a workspace sets both **Sealed Safety Data storage** and **Safety Case and Transcript storage**, the two should name one bucket. With different buckets, Transcripts and Safety Cases might never show up, regardless of the successful save.

**"We revoked the key and calls still work, so nothing broke."** On Claude Platform, once a customer-managed key has taken effect, revoking or disabling it can leave requests succeeding for up to an hour. When that window ends, the workspace's requests fail.